Adding an operator rule once a chat or agent session is already underway can be done in two Claude products. Code that calls the Messages API appends a `role: "system"` entry to `messages` at the spot where the rule takes effect, while code that drives Managed Agents sends an event named `system.message`. Both routes belong to the feature called mid-conversation system messages. Check the model first, since support is limited to select Claude models. On data handling, the feature qualifies for zero data retention (restrictions apply to Covered Models) and for HIPAA readiness.